A carpooling site creates a rider profile the instant someone returns from the Claude login screen, with no intermediate page. Closed profiles stay in the database indefinitely, name and email included.

Both habits conflict with the terms for Sign in with Claude (beta). Section 2 of Anthropic's Linked Identity Terms covers Sign-In Data, such as a user's name and email address, and sets these duties:

- Maintain a privacy policy that covers Sign-In Data.
- Present that policy and the site's own terms to the user before creating an account for them.
- Delete Sign-In Data within 30 days after the user's account with the site closes or at the user's request, unless law requires keeping it.

The developer adds a screen with both documents ahead of profile creation, and a deletion job that runs on account closure or on a rider's request. The terms are at https://www.anthropic.com/legal/linked-identity-terms.